**Can a CwdChanged hook stop a `cd`?**

*I assumed that returning `"continue": false` from my Claude Code CwdChanged hook would keep Claude from changing directory. It moves anyway. What's wrong with my hook?*

Nothing is broken. CwdChanged hooks run when a shell command in the main conversation changes the working directory, and they have no decision control, so they cannot block that change. Claude Code throws away the `continue` field from their JSON output.

Two output fields do get read. `watchPaths` sets the dynamic list of files that FileChanged hooks monitor, and `systemMessage` is displayed as a brief terminal notification in interactive sessions. That message never enters the SDK message stream, so an SDK client won't see it there.